**Q: I added an advisor model to my Claude agent and it still gets the edge cases wrong. Is the advisor giving bad advice?**

Check first whether it was asked at all. With the Claude API advisor tool (beta `advisor-tool-2026-03-01`), the cheaper driver model decides when to consult the stronger model, and it may rule on borderline cases alone. That was the failure seen in the Claude Cookbook cost optimization eval (August 9, 2026), which paired Haiku and low-effort Sonnet drivers with an Opus advisor on ten insurance claims. Claims that the driver consulted on came back correct. The misses were borderline escalation cases that the driver decided without asking. Gating the consult on a cheap signal, such as a payout threshold or a fraud score band, is where the pattern works best.